# How to Find Every Use of Claude Opus 4.5 in a Multi-Cloud Codebase

Claude Opus 4.5 is deprecated on the Claude API, meaning that it works but is no longer recommended, and it retires on January 22, 2027. Planning a move to Claude Opus 5.6, the recommended replacement, begins with an inventory of the places that call the old model. The ID is written differently by platform, so an exact-match search for one form misses others.

**Step 1: Search for the shared substring.** Every form of the ID contains `claude-opus-4-5`. This shell command lists matches with file names and line numbers:

```bash
grep -rn "claude-opus-4-5" .
```

**Step 2: Sort the matches by shape.**

- `global.anthropic.claude-opus-4-5-20251101-v1:0` is the Bedrock-style ID. It indicates Amazon Bedrock, where Claude Opus 4.5 runs on the `bedrock-runtime` endpoint. Look nearby for calls to the InvokeModel or Converse API.
- `claude-opus-4-5@20251101`, with an `@`, belongs to Claude Models on Google Cloud (Google managed).
- `claude-opus-4-5-20251101`, with a hyphen before the date, is used by Claude Models on Google Cloud (Anthropic managed) and by the Claude API.
- The undated `claude-opus-4-5` is the ID on Microsoft Foundry and on Claude Platform on AWS, and it is also the Claude API alias.

**Step 3: Resolve the ambiguous matches.** The last two shapes each map to more than one platform, so read the surrounding client setup to see where the request goes.

**Step 4: Keep the two AWS routes apart.** Amazon Bedrock and Claude Platform on AWS are separate platforms with different IDs for Claude Opus 4.5. Record them as separate rows in the inventory, and do the same for the two Google Cloud offerings.